The Implementation Guide for HIPAA Entities, found on the Anthropic Trust Center, holds the contractual list of Eligible Services under Anthropic's Business Associate Agreement (BAA). The BAA is the agreement that covers Anthropic's HIPAA-ready services, such as the first-party API, Claude in Microsoft Foundry and Enterprise plans. A Claude Enterprise organization that needs the contractual list should look in this guide.